**Refusing reused or misaddressed assertions**

Sending the same signed JWT twice to a Claude connector's authorization server should fail on the second attempt. A JWT addressed to some audience other than that authorization server's issuer should fail too, and the value to compare is the `aud` claim. These JWTs are the identity assertions of Enterprise Managed Auth, which lets organizations on Claude Team and Enterprise plans connect users without individual OAuth consent screens. Developers test the repeat presentation and the wrong `aud` as separate refusal cases ahead of launch.